Amazon Bedrock IDs for the latest Claude models differ from the Claude API IDs:

- Claude Fable 5.2: `global.anthropic.claude-fable-5-2`
- Claude Opus 5.6: `global.anthropic.claude-opus-5-6`
- Claude Sonnet 5.6: `global.anthropic.claude-sonnet-5-6`
- Claude Haiku 5.5: `anthropic.claude-haiku-5-5`

Each listed value is the ID on Bedrock's bedrock-mantle endpoint. For a model that Bedrock serves only on its bedrock-runtime endpoint, the value is the inference profile ID instead.